**Meeting notes: rolling out Claude Team API credits to the engineering group**

**Item 1: who makes the claim.** Marco volunteered as Admin of our Claude Console organization, but he is an ordinary member of the Claude Team plan. Claiming the plan's monthly Claude API credits takes two roles in one person: Primary Owner or Owner on the Team plan, plus Admin or Billing in the Console organization. (On Max or Ultra, the plan-side role is the subscriber.) Lena is an Owner and will be given the Billing role. Had we lacked an organization, she could have created one at platform.claude.com or during the claim flow.

**Item 2: whether each person gets an allowance.** No. Each Standard seat contributes $20 USD and each Premium seat $100 USD, but the amounts are pooled into one monthly balance capped at $500 USD. Our eight Standard and two Premium seats produce $360 USD. The discounted Nonprofit and Scientists Team plans use identical rates.

**Item 3: keeping the batch-evaluation project from draining the pool.** All usage of covered products in the linked organization draws from that same balance. The way to cap one project is to give it a dedicated workspace and set a spend limit on that workspace.

**Item 4: effect on daily Claude use.** Sam asked whether the credits let people chat more or run longer Claude Code sessions. They don't, because usage limits in Claude and Claude Code are unchanged.

**Actions.** Marco arranges Lena's Billing role. Lena links the organization. Sam creates the evaluation workspace and sets its spend limit.